`tls.crt` and `serving-ca.crt` are certificate files that setup steps for Claude Code's self-hosted Agent Proxy check or install. Behind a TLS terminator (a load balancer or another proxy in front that terminates TLS), use the terminator's certificate and the CA that signs it in each such step. The certificate still has to name the host that runners use. The interception CA, with which the proxy signs a certificate for each host a session reaches, doesn't change. If the terminator's CA is public, runners need nothing extra in their system CA bundle for it.